**I hand-edited `.mcp.json` with three servers. Two load in Claude Code and one has vanished. If I'd made a mistake, wouldn't the whole file fail?**

Not for a malformed entry. When one MCP (Model Context Protocol) server entry in `.mcp.json` is malformed, Claude Code skips that entry and still loads the rest, which matches what you're seeing. To find the mistake, run this from your shell:

```bash
claude mcp list
```

Look for the parse warning in the output, which names the offending field. Correct that field in `.mcp.json`, then start a new Claude Code session in the project, since the file is read at startup, and check `/mcp` for the missing server.